**Import from Server Card… (MCP Inspector web client)**

**Add Servers → Import from Server Card…** in the MCP Inspector web client (2.21.0 and later) adds a remote MCP server from its Server Card, the static JSON document describing how to connect to it. The dialog takes one input, labeled **Card URL, MCP server URL, or domain**. When the input is a URL, the Inspector fetches it as a card. If the response isn't a card, the reserved location `<url>/server-card` is tried once. The validation results state which of the URLs answered.